21 CFR Part 54, titled Financial Disclosure by Clinical Investigators, is the regulation behind the conflict-of-interest policy in the clinical-trial-protocol skill from Anthropic's life-sciences repository. Under that policy, all investigators and sub-investigators disclose their financial interests. Investigators fill out a financial disclosure form annually and again at study completion, then submit it to the sponsor. The sponsor maintains the disclosure records and submits them to the FDA with the marketing application.